The skeleton of a Rust program that calls Claude starts with an asynchronous entry point: `async fn main() -> anthropic::Result<()>`, marked with `#[tokio::main]`. Its `use` statement takes three message types from `types::messages` in the `anthropic` crate (`MessageCreateParams`, `MessageParam` and `Model`) along with `Client`. The first line of the body obtains the Anthropic Rust SDK client, and the expression that does so is `Client::from_env()?`.

```rust
use anthropic::{Client, types::messages::{MessageCreateParams, MessageParam, Model}};

#[tokio::main]
async fn main() -> anthropic::Result<()> {
    let client = Client::from_env()?;
    Ok(())
}
```